A developer building an internal status page wants to show a label whenever the company's trace export is off, and he needs the complete list of causes his page may have to display.

The export is defined with the Anthropic Terraform provider, currently in public beta, as an `anthropic_beta_telemetry_destination` resource. This is an OpenTelemetry destination, an OTLP/HTTP endpoint to which workspace spans are sent. Its `state.disabled.reason` attribute records whether a caller or the API disabled the destination and, in the API's case, why. Four nested attributes sit under it, each read-only:

- `caller`
- `invalid_address`
- `redirect`
- `sustained_failure`

He therefore writes four labels, one for each path: `state.disabled.reason.caller`, `state.disabled.reason.invalid_address`, `state.disabled.reason.redirect` and `state.disabled.reason.sustained_failure`. Since breaking changes may occur while the provider is in beta, his configuration may need updates later.